**Help desk log: three Claude login tickets**

**Ticket 1: "I'm in my personal Claude, not the company one."**
The employee had an individual Claude account and an Enterprise plan account under one email address. The technician had them click their initials in the bottom left corner, select the Enterprise account, and confirm that the check mark sat next to it. This works the same way for a Team plan account. A colleague whose accounts were on two different addresses had to log out and log back in with the other address.

**Ticket 2: "My account was made with Apple's Hide My Email and I can't get in on Claude Desktop."**
The login has to use the @privaterelay.appleid.com address together with "Continue with email." The secure link goes to that relay address, and Apple passes it on to whichever inbox is chosen in Hide My Email settings. No email appeared at first, so the user checked that forwarding was turned on and aimed at an inbox they could open. The message then arrived, and clicking "Sign in with Claude.ai" in it was the step that logged them in.

**Ticket 3: "The login email came, but the link fails."**
The technician first asked for the exact error message. A message about a phone number, seen during account creation or a first login, would have pointed to phone number verification. This was an existing user with a different error, so the next stop was the Claude status page, which lists known disruptions and maintenance. It showed an ongoing system-wide incident, and the advice was to hold further troubleshooting until service was restored.